Yusuf lets Claude Code run build scripts that spawn further programs, and he wants those programs kept away from unrelated folders and hosts. Approving each top-level command tells him little about what its children do.

Sandboxing addresses that layer. Claude Code's sandbox uses OS-level enforcement to restrict the filesystem and network access of shell commands. It covers commands from the Bash, PowerShell and Monitor tools, and it extends to their child processes. Permissions work alongside it, controlling which tools Claude Code uses and which files or domains it reaches.

Yusuf should review two places when working out what the sandbox permits, because Claude Code builds the final sandbox configuration by merging paths and domains from the sandbox settings with those from permission rules in his settings. He should also keep the limit in mind: the sandbox isn't a security boundary.